**Print the paths first, then delete them**

Running a substitution by itself, reading the paths it prints, and then passing those literal paths to `rm` gives Claude Code a target it can inspect in advance. That sequence is the fix when a recursive `rm` gets its whole target from `$(...)`, as in `rm -rf "$(pwd)"`. Claude Code has no way to verify such a target ahead of execution, so its critical-path check, the safeguard for directories like the filesystem root and your working directory, flags the command. Claude is told to follow this same sequence by the prompt.